**The `scripts/` folder of the daily-brief quickstart**

Four helper scripts ship with daily-brief, a scheduled Slack briefing agent on Claude Managed Agents in anthropics/claude-quickstarts. `scripts/run.sh` starts a run now, shows what happened and prints the run's cost. `scripts/seed-preferences.sh` writes `preferences.md` into the preferences memory store. `scripts/reset-state.sh` empties the state store after testing so that the first real run starts clean. `scripts/teardown.sh` removes all six resources that setup created.

```bash
scripts/seed-preferences.sh preferences.md
scripts/run.sh
```